**The conversation loop for Claude tool use**

A conversation loop is the piece of application code that handles multi-turn tool use with Claude on Google Cloud's Vertex AI. It keeps sending the conversation to Claude until Claude stops requesting tools, which are the functions that the application's server runs on Claude's behalf. Each pass makes one check on the response. If the response isn't asking for a tool, it is the final answer and the loop ends. If it is asking for one, the application runs the tool and repeats.